A mobile backend developer spends his afternoons nudging a new release out to more users by hand, watching dashboards and pulling back when errors climb. Anthropic's Continuous Integration team hands much of that stage to Claude. According to Sachin Malhotra's August 18, 2026 article, most of the team's deployments happen behind a feature flag. Malhotra created a separate agent in Claude Code, distinct from the Claude Tag on-call agent and running with his own permissions, that can do progressive deployment behind each of these flags. The first stage of the rollout usually has Claude managing canary traffic, monitoring for issues, and automatically ramping a given feature flag up or down. Malhotra gave no further detail, saying the topic could fill an entirely separate article.